A freelance developer starts a long agent job for a client's online shop, rewriting product descriptions to a set standard. She has other work that afternoon and does not want to sit watching for the job to finish. Claude Managed Agents supports webhooks, which notify the developer when the agent is done. Anthropic stated this in its May 6, 2026 announcement that multiagent orchestration and outcomes had reached public beta under the `managed-agents-2026-04-01` beta header.

The sequence has three parts. She defines an outcome, meaning she writes a rubric for what success looks like. She lets the agent run, during which a separate grader checks the output against the rubric in its own context window, says what needs to change, and the agent takes another pass. She then gets notified by webhook when it is done.